On her first day with a webinar vendor, Fatima has the Zoom kit unpacked on her Windows machine. She needs the declarations for in-meeting messages and does not know which folder to open.

The Windows Meeting SDK guide in the Zoom plugin (anthropics/knowledge-work-plugins) gives both the place and the naming rule. Feature headers for the Zoom Windows Meeting SDK sit in `SDK/x64/h/meeting_service_components/`, and each is named `meeting_[feature]_interface.h`, with the feature's name in the middle. Its two examples are:

```
meeting_audio_interface.h
meeting_chat_interface.h
```

Fatima wants the second one. Finding the header is the first step in the guide's recipe for any feature, because the header declares the interfaces the code will use: one for callbacks and one for actions and queries.